To save on hardware, a solar installer wants the backup for its quoting tools' connection to Claude to live on a machine that already connects Claude to its crew-scheduling tools. The developer is about to paste the usual commands, which start with:

```bash
mkdir -p mcp-tunnel/config && cd mcp-tunnel
```

He should look at that machine first. When adding a Docker Compose host to a Claude Enterprise MCP tunnel, a host that already runs a tunnel stack from a directory named `mcp-tunnel` needs another install name. Using the same name replaces the existing stack's containers and can overwrite its files, which here would hit the crew-scheduling connection. He picks a different install name for the quoting tunnel's install and continues with the remaining steps for an added host under that name.